**Three files around a Safety Case, and who writes each**

A Safety Case, in the Enterprise Frontier Safeguards beta, is Anthropic's request that a customer's team investigate a set of messages. Besides the Safety Case file itself, three kinds of JSON file in the customer's Case bucket carry the review.

The *Transcript* is the material under review. Anthropic writes it as a readable copy of a single message, covering the prompt and Claude's response, and records its location in the Safety Case file's `object_key`. A reviewer should treat it as edited rather than exact: thinking blocks are gone, MCP server tokens are redacted, and images or documents can show up as placeholders.

The *Safety Notice* is correspondence from Anthropic. It concerns one or more Safety Cases, or the organization as a whole. When it is written as a file, it sits at `review-notices/<id>.json`, and Anthropic never changes it afterward. The bucket is an incomplete record of notices, because Anthropic writes only some of them as files, while the Safety Cases API lists every one. A notice's `respond_by` value states when Anthropic asks for an answer, or is `null`. That value adds no time to the 7 calendar days allowed for responding to a Safety Case.

The *response file* is the only one of the three that the customer writes. It reports that the team investigated and what it found, and it is the way to respond without the Safety Cases API. On Amazon S3 it belongs at `review-responses/<case_id>.json`. In Google Cloud Storage the path is `<organization ID>/review-responses/<case_id>.json`. The ID in the file name is the Safety Case's `id`, which starts with `rvc_`, and it must equal the `case_id` field inside the file.